A role, XML-tagged documents, a request placed last and a quote-first step can all share one prompt for current Claude models (Claude 4.6 and later models and Claude Haiku 4.5 included). The physician's-assistant example shows the combination, with double-brace placeholders standing for the text of each of its three files:

```xml
You are an AI physician's assistant. Your task is to help doctors diagnose possible patient illnesses.

<documents>
  <document index="1">
    <source>patient_symptoms.txt</source>
    <document_content>{{PATIENT_SYMPTOMS}}</document_content>
  </document>
  <document index="2">
    <source>patient_records.txt</source>
    <document_content>{{PATIENT_RECORDS}}</document_content>
  </document>
  <document index="3">
    <source>patient01_appt_history.txt</source>
    <document_content>{{PATIENT01_APPOINTMENT_HISTORY}}</document_content>
  </document>
</documents>

Find quotes from the patient records and appointment history that are relevant to diagnosing the patient's reported symptoms. Place these in <quotes> tags. Then, based on these quotes, list all information that would help the doctor diagnose the patient's symptoms. Place your diagnostic information in <info> tags.
```